**Claude Fable 5.2 has its own rate limit**

Claude Fable 5.2 (`claude-fable-5-2`) is rate limited independently of Claude Opus 5 (`claude-opus-5`). The two limits are separate, and Claude Fable 5.2's token limits are lower, tier for tier. Headroom observed while running Claude Opus 5 therefore doesn't show how much traffic the newer model will allow. Look up your organization's rate limits first, and move production traffic to the new model ID only after that check.